**My `PreToolUse` script already prints JSON decisions. If I also attach it to the event for skill-loading commands, do I have to switch `hookEventName` depending on which event called it?**

You don't. Claude Code's `PreSkillShellCommand` event (v2.1.332 or later), which fires before shell commands that run while a skill or command loads, accepts a JSON response in the PreToolUse format. When one script serves both events, leave `hookEventName` as `PreToolUse`.

If you write a script that runs only on `PreSkillShellCommand`, you can set `hookEventName` to `PreSkillShellCommand` instead. The format is shared, but not every decision has the same effect: on this event, `permissionDecision: "ask"` or `"defer"`, or any `updatedInput`, blocks the command as `"deny"` does.